A Terraform plan for resources of the Anthropic Terraform provider (beta) mirrors state: the configured values that state holds also appear in plan output. They travel wherever the plan is posted, including pull-request comments and CI logs. Two kinds of values don't show. A value marked as sensitive is hidden from the plan, though it's still stored in state, and a write-only value is kept in neither place.